**Starting from zero on measuring our Claude-powered app. What's a sensible size for the test set, or do we need to nail the final size now?**

Aim for roughly fifteen to a hundred inputs, and don't treat the number as final. An eval consists of a set of input examples, a way to run your app on each one, and a way to grade each output. Below fifteen inputs, one flaky case moves the score too much. Far above a hundred, the app's owner is unlikely to read them all before approving the set. You can add cases later. One caveat applies if you already plan to hill-climb, meaning improve the app iteratively against the score: size the set by the change you want to detect as well.